**Q: What are the lint and `unsafe` rules in the Anthropic SDK for Rust?**

A: In the library code of the Anthropic SDK for Rust (the `anthropic` crate, repository anthropics/anthropic-sdk-rust), `unsafe` is forbidden and the `clippy::pedantic` lint group is on. The repository's CLAUDE.md names two places for exceptions. The crate's own exceptions are kept in `src/lib.rs`, and each is written with its reason. Any other `allow` goes on the one item it is for. A contributor who needs to silence a lint for a single function therefore puts the `allow` on that function.